**Q: I've used the Zoom Meeting SDK for a while and want to audit our code for anything tied to Windows. What under the meeting service is Windows-specific?**

A: Look for the controllers guarded by this condition:

```
#if defined(WIN32)
```

The Zoom plugin's singleton hierarchy guide for the Zoom Windows Meeting SDK, in Anthropic's knowledge-work-plugins repository, places that group under `IMeetingService`. It includes `IMeetingUIController`, `IMeetingRemoteController`, `IMeetingH323Helper`, `IMeetingPhoneHelper`, `IClosedCaptionController`, `IZoomRealNameAuthMeetingHelper`, `IMeetingSignInterpretationController`, `IEmojiReactionController`, `IMeetingAANController`, `IMeetingWhiteboardController`, `IMeetingDocsController`, `IMeetingPollingController`, `IMeetingRemoteSupportController`, `IMeetingIndicatorController` and `IMeetingProductionStudioController`. Each of these is a Level 2 leaf. The same group also holds `IMeetingLiveStreamController`, `IMeetingQAController`, `IMeetingInterpretationController`, `IAnnotationController` and `ICustomImmersiveController`.